A reviewer of the Anthropic SDK for Java may come across a helper calling the default `jsonMapper()` instead of using the client's `jsonMapper` option, a `System.err` warning with no log-level check, or an `@Isolated` test where the Tests rules in `CLAUDE.md` call for `@ResourceLock`. None of the three should be reported. They form the "Don't report these" list under "This repository's own rules" in the repository's REVIEW.md.